**Steering a feedback analysis toward decisions**

Someone who wants to learn which problems recur across channels, which complaints sound most urgent, whether separate requests hide one shared need, and which items deserve priority over noise should write those questions into the prompt given to Claude. That same prompt should also identify where the feedback comes from, for instance 90 days of Intercom conversations, second-quarter survey responses and notes from six user interviews. Named sources plus explicit questions are the recommended way to describe a feedback analysis task in the Claude app.